# Quiz: predict the stored configuration

Scope: Claude Managed Agents (beta), updates that keep `multiagent.type` at `"multiagent_20261001"` (a type absent from Amazon Bedrock). The `multiagent` block holds three independently switched settings: `workflows` (dynamic workflows), `subagents` (delegation) and `advisor` (a model consulted for guidance).

**1. An agent is created with only `{"type": "multiagent_20261001"}`. What is on?**
Workflows and delegation, since both default to enabled. The advisor is off by default. Restricting the agent to workflows requires `"subagents": {"type": "disabled"}`.

**2. `subagents` is disabled. An update sends only `workflows`. Does delegation return?**
No. Anything omitted keeps its stored value, and a disabled setting stays off until an update turns it on.

**3. The next update sends `"subagents": null`. Now what?**
Delegation is on. `null` resets the setting, and everything inside it, to defaults, and this default is enabled. `"workflows": null` behaves the same way.

**4. Two agents are stored in `workflows.predefined_agents`. An update sends a list with a third agent only. How many remain?**
One. A list you send replaces the stored list.

**5. `workflows` is stored as disabled, and an update sends `{"type": "enabled"}`. Where do the unsent fields come from?**
From their defaults. A setting sent with a different `type` replaces the stored setting whole.

**6. What is missing from `"advisor": {"type": "enabled"}`?**
The `model`. The advisor has no agent list, and an enabled one needs a model:

```json
"advisor": { "type": "enabled", "model": "claude-opus-5-6" }
```

**7. May an update send `"workflows": {"predefined_agents": []}`?**
Not in that shape. Every object in the update needs its `type`.